Cleaning up an inherited shell profile, Amara finds a line meant to limit how long Claude Code waits to connect to the API. She has changed the number several times and seen no difference.

The line sets `CLAUDE_CODE_CONNECT_TIMEOUT_MS`, which was removed in Claude Code v2.1.186 and does nothing now. It used to give a streaming API request its own timeout for the connect, TLS, and response-header phase.

She should delete it and use `API_TIMEOUT_MS` in its place:

```bash
export API_TIMEOUT_MS="1200000"
claude
```

If her real concern is the wait for response headers on a streaming request, the variable to look at is `CLAUDE_STREAM_FIRST_BYTE_TIMEOUT_MS`, which covers that phase.